# Design note: an internal pre-check service for plugin marketplaces

**Goal.** Let plugin authors in a Claude Enterprise organization find out whether their marketplace would synchronize into claude.ai before anyone connects it. The service wraps the Plugins API, which excludes Claude Platform (Claude Console) organizations and those with HIPAA readiness enabled.

**Routing.** A submitted `.zip` goes to Validate Plugin Marketplace Archive at `POST /v1/organizations/plugin_marketplaces/validate_archive`. A submission that names a public GitHub repository belongs with the other endpoint, Validate Plugin Marketplace Repository.

**Credential.** The archive endpoint accepts an Admin API key with either `read:plugins` or `write:plugins`. The service holds `read:plugins`, which is sufficient for validation. A key scoped only to `read:org_audit` or `read:compliance_org_data` would not work, because neither scope grants the endpoint.

**Headers.** Sending `anthropic-beta: ce-plugins-2026-09-01` is optional. The service omits it and therefore always sends `anthropic-version`, which any request lacking the beta header must include.

**Keeping results.** Authors want to reopen a result the next day, so the service saves each response itself. The returned `BetaPluginMarketplaceValidationReport` is not a stored object and cannot be fetched from the API afterwards. The Compliance API activity feed is no substitute, since archive validation records nothing there.

**Retry ceiling.** When the report's `manifest_error_code` is `marketplace_validate_deadline_exceeded`, the right first response is to repeat the request later. The service stops after a few attempts, because this code can come back on retry when plugin sources outside the marketplace are too numerous or too large. It then shows the author the code together with the `manifest_error` text.